**I assumed the request model and response model on an Anthropic SDK trace span are always the same value, so I only chart one. Is that safe?**

No, the two can differ. On the OpenTelemetry spans that the Anthropic SDK emits (a beta feature, so names can change between versions), `gen_ai.request.model` is what you asked for and `gen_ai.response.model` is what came back. They diverge when you passed a model alias or when a fallback model served the request.

`gen_ai.response.model` belongs to a group of four response attributes. The others are `gen_ai.response.id`, which holds the message's `msg_` ID, `anthropic.message.stop_reason`, and `anthropic.response.service_tier`. A completed Messages API call might show `end_turn` as the stop reason and `standard` as the service tier.